A nurse in New Zealand was about to leave for a five-day hiking trip without phone signal at the end of May 2025. She had referred several coworkers to Claude and figured that any prize would wait until she returned.

Under the Official Rules of the Claude 4 Invite Sweepstakes, Anthropic's 2025 referral drawing, it might not have. Potential winners were notified by email and had to respond with the requested information within 72 hours of the date the notice was sent. The clock ran from sending, not from reading. Missing the deadline meant forfeiting the prize, and Anthropic had the option to award it to an alternate winner. A prize notification or prize returned as undeliverable could also lead to disqualification and selection of an alternate. She needed a working email address and a way to answer within 72 hours.